**Keeping claude.ai memory out of a 3P deployment**

Turning off memory for everyone is how an administrator stops claude.ai memory from arriving in Claude Desktop on third-party (3P). From Claude Desktop 20.10192.0 on, a user who imports a claude.ai data export can also receive what Claude remembers about them on claude.ai. Once imported, that memory takes effect immediately, and runs of scheduled tasks use it as well. Users choose whether to include it with a checkbox in the import wizard, which is preselected for anyone who signed in to claude.ai to get the export.